**The process died mid code exchange and the response never got saved. The customer approved `offline_access`. Now what?**

Link that customer again. In Linked billing, which belongs to the Claude Platform OAuth beta, approving `offline_access` gives the connection a refresh token, and a lost code exchange response is one of three credential problems with the same remedy. The other two are a refresh token that you lost and a refresh token that leaked.

In all three cases, relinking has two parts: unlink the customer if their profile shows **Linked**, then have them approve again with their existing user profile and the same scope. Billing through the connection stops from the unlink until the new code exchange succeeds, so arrange the timing with someone who has the Admin or Billing role in the customer's organization.